The effort setting affects how often progress updates appear. On models that support them, such as Claude Opus 5.6 and Claude Fable 5.2, Claude writes fewer of these between-tool-call notes at higher effort. Long chains of tool calls also bring fewer updates. An app that shows the notes through the Messages API beta setting `thinking.display: "updates"` should expect sparser status lines under either condition.